**I'm new to quality work. If the Claude for Manufacturing inspection-to-capa chain searches our history and finds no earlier case of a defect, does that mean it was a one-off?**

It does not. When no prior history of the problem exists, the `inspection-to-capa` skill in Anthropic's Claude for Manufacturing plugin tells Claude to say so plainly, and it gives the reason: "Absence of recurrence is not evidence of a one-off." An empty search result is reported as an empty search result, with no conclusion drawn that the nonconformance will not come back. The search itself is step 3 of the chain. It runs automatically when the nonconformance report (NCR) is written, looking for the same problem and for whether any earlier fix held.